**Q: Is it one environment per agent in Claude Managed Agents? We have a code reviewer running and are about to add a changelog writer.**

No, the relationship isn't one-to-one. An environment is the config for the sandbox where an agent's tools execute, and environments are shared across agents. The agent config (tools, skills, model, system prompt) is a separate object, and each run of an agent is a session.

Before creating anything for the changelog writer, check what already exists. The environment behind your code reviewer can serve the new agent too. Confirm that its networking choice lets the changelog writer reach every external host it needs; under `limited` networking, for example, MCP servers and web tools depend on what the environment allows.